A technical writer at a tutoring company is preparing an internal help page for engineers who are embedding Zoom meetings in the company's Android app. He wants to cover the questions that developers tend to ask.

The Zoom plugin for Claude, in Anthropic's knowledge-work-plugins repository, gives him an outline. Its Android Meeting SDK reference, `skills/meeting-sdk/references/android.md`, lists three common forum questions:

- "How do I integrate the SDK with Gradle and resolve dependency conflicts?"
- "How do I implement custom UI (vs default UI)?"
- "How do I get audio/video/raw data access?"

These give him three headings: build setup with Gradle, including clashing dependencies; the choice between a custom interface and the default one; and access to audio, video or raw data. The same reference names `../android/SKILL.md` as the place to start.